**Decision guide: which model setting for a Claude Managed Agents agent?**

Every agent in Claude Managed Agents needs a `model`, one of two required fields at creation (the other is `name`). The launch-your-agent skill gives Claude these rules for filling it in.

*What is available?* `GET /v1/models` returns the model list.

*No special constraint on speed or cost?* Take the default, the newest Opus-class model.

*Does speed or run cost weigh more for the use case?* Move to Sonnet-class. The skill's examples are high-frequency runs, latency-sensitive paths, and a founder who requests a cheaper or faster agent.

*Is fast mode wanted?* Pass the model as an object with a `speed` value. Fast mode is limited to Opus 5.5, Opus 5 and Opus 4.8.

```json
{"id":"claude-opus-5-5","speed":"fast"}
```

*Is an effort level or inference geography needed?* The object form also accepts `effort`, ranging from `low` to `max`, and `inference_geo`, which is `"us"` or `"global"` and applies to Claude 4.6 and later models.

*Which tool sends the choice?* The skill treats curl and the `ant` CLI (`brew install anthropics/tap/ant`) as equivalent, so the agent can be created with `POST /v1/agents` or with `ant beta:agents create`. It also states that the Python and TypeScript SDKs follow the same shapes exactly, as `client.beta.<resource>.<verb>`.

The creation body may also hold `system`, `tools`, `mcp_servers`, `skills`, `multiagent`, `description` and `metadata`. An agent is created a single time and is versioned, so the returned `id` and `version` (1 at the start) should both be saved.